"How do I get a value back out of a script that runs inside a web page?" asks a data analyst who is reviewing browser automation for her team's sales dashboard. Out of habit, her draft ends the way a function body would, with the word `return`.

The Claude API's beta Messages reference defines a browser toolset action called `javascript_exec`, whose input type is `BetaBrowserJavaScriptExecInput`. It executes JavaScript in the page context and returns the value of the last expression. Because that last expression supplies the result, the code should be written as the expression to evaluate, and the reference warns: "do NOT use `return`".

Suppose her dashboard keeps a number in `window.orderCount`. The form to avoid is `return window.orderCount`. The correct input leaves the keyword out:

```json
{
  "text": "window.orderCount"
}
```